**`SELF_SIGNED_CERT_IN_CHAIN` in Claude Code**

`SELF_SIGNED_CERT_IN_CHAIN`, along with other TLS errors in Claude Code, means that your company injects its own certificate. The fix is to point Node at the corporate CA (certificate authority) bundle:

```bash
export NODE_EXTRA_CA_CERTS=/path/to/company-ca.pem
```

Replace the path with the real location of the bundle. Add the line to your shell profile as well, so that the setting persists.